**Why a complex operation needs numbered steps**

Claude is kept from skipping a critical validation when that check is a clear step with a fixed position in a sequence. Authors of Agent Skills, which are packaged instructions that Claude loads from a `SKILL.md` file when relevant, should therefore break a complex operation into ordered steps. Anthropic's examples open with a checklist of the steps and then expand each one under a bold heading like `**Step 5: Verify output**`, with the instructions beneath it. This arrangement is known as a workflow.